**Where do I declare the source document for a test case so it shows up in the hill-climbing report?**

Put it on that case's row in `results.jsonl`, the file where a Claude API eval hill-climbing run records one line per case per repetition. Input artifacts go in an `attachments` list on the row:

```json
"attachments": [{"kind":"pdf","ref":"baseline/inputs/case_3.pdf","alt":"source doc"}]
```

Here `kind` gives the artifact type, `ref` is the file's path relative to the flow root, and `alt` is an optional description. The full report viewer renders input attachments above the first user turn, so a reviewer sees the document before reading the conversation about it.